**Design note: how AI Fluency for Scientists (beta) handles changing models**

AI Fluency for Scientists, a structured Claude Academy program in beta for approaching scientific work in an AI-fluent way, addresses the fact that AI itself keeps changing. Two of its parts take up that problem from different directions.

The first is exploratory. "Find the edge of Claude's evolving capabilities" starts from the observation that AI capabilities are advancing rapidly. It holds that being truly AI literate means staying adaptive, keeping an experimental mindset, and learning to think bigger about what is possible. Learners come away having seen for themselves how far AI can go today, and they rework one of their own ideas into a more ambitious version.

The second is quantitative. "Set benchmarks for the progress that matters to you" notes that new models appear often and that their public scores reveal little about any one scientist's work. Its answer is a personal benchmark, meaning a repeatable way to measure whether AI is improving at the tasks the scientist cares about. The learner also decides ahead of time what to do once that improvement shows up. With the benchmark in hand, judging whether a newly released model is better at one's work takes minutes.

That benchmark contains five tasks and is one of three things a learner builds during the course. The other two are a workspace where Claude already knows the learner's research, which ends the need to keep explaining it, and an agent that finds new papers in the learner's field and delivers a report every week.